`AnthropicInferenceAccess` belongs to a set of five managed IAM (Identity and Access Management) policies that AWS offers for Claude Platform on AWS, the service where Anthropic runs Claude and AWS handles access control. `AnthropicSelfHostedEnvironmentAccess` is in the same set. Completing it are `AnthropicFullAccess`, `AnthropicLimitedAccess`, and `AnthropicReadOnlyAccess`. Each name starts with `Anthropic` and ends with `Access`, and together the five address common access patterns.